**I'm new to this space, but I assumed a startup like Kai would have seen AI progress coming and planned around it. Has the pace matched what its founders expected?**

It has outrun their expectations, by the account of Galina Antova, co-founder and CEO of Kai. The cybersecurity company builds an AI-native platform for autonomous defense with Claude as the analysis layer. Speaking in Anthropic's customer case study on Kai, Antova said: "Frontier model advances are accelerating what is possible faster than we anticipated when we started building." Kai did start with frontier models in view: co-founder and CTO Damiano Bolzoni said the company was conceived and built when Claude and frontier models already existed. Even so, Antova's point was that what became possible moved faster than the team had foreseen.